A payments consultant was preparing a talk and wanted an example of a very large, heavily regulated financial company that had rolled out an AI assistant to thousands of staff. Audiences at banks tended to dismiss examples from small startups.

PayPal fits that need. It is the subject of a Claude customer case study on claude.com titled "Scaling AI for over 12K employees." The study describes PayPal as operating one of the world's largest digital payments networks, trusted by hundreds of millions of consumers and merchants. It also notes that PayPal is a globally regulated financial institution, so the technology it builds and ships must meet a heightened, complex set of compliance requirements. The consultant could cite both the scale of the network and that regulatory setting when introducing PayPal's use of Claude.